At a municipal recycling contractor, alerts about Claude's actions should go to different teams depending on who operates the tool involved. The developer has been guessing from tool names.

Inference hooks, available only to Claude Enterprise organizations, supplies that directly. Each `tool_use` block in a tool call frame (the request for a verdict on Claude's tool calls) includes `tool_info.type`:

- `"platform"`: run by the Claude API while serving the request.
- `"application"`: run by Anthropic as part of the application that made the request.
- `"third_party"`: on a server Anthropic knows of, such as a connector or an MCP server, which doesn't mean Anthropic vetted it.
- `"client"`: any other tool, usually run by the application calling Claude.

New values might appear. For an unfamiliar one, the server should still return a verdict instead of an error and shouldn't expect any other field. Routing alerts by `type` is fine, but `type` alone is no basis for allowing a call.